**A cut-off part that never reached the save handler**

Ravi generates long equipment manuals with Claude on a beta stream, with `resumption` enabled and the `resumption-2026-10-08` beta. One reply was cut off mid-chapter. His handler for completed parts stayed silent for that chapter, and he could not find it in the message's `content`.

This is how the Anthropic TypeScript SDK treats the case. Under those settings, a content block that was cut off fires `incompleteContentBlock` in place of `contentBlock`, passing a `BetaIncompleteContentBlock`. The block also moves from the message's `content` to its `incomplete_content`. The event exists on beta streams only. Ravi adds a second listener to his beta stream so that whole and partial blocks are handled separately.

```ts
// stream: a beta stream with resumption enabled and the resumption-2026-10-08 beta
stream.on('contentBlock', (content) => console.log('complete', content));
stream.on('incompleteContentBlock', (content) => console.log('cut off', content));
```